`code_execution_result` blocks disappear when an integration leaves `code_execution_20250522`, the legacy Python-only version of Claude's code execution tool. On `code_execution_20250825` or later, the Claude API no longer sends them and returns new response types for Bash and file operations in their place: `bash_code_execution_result` and `text_editor_code_execution_*_result`. This is the part of the upgrade that is easy to miss, because Python-only workflows themselves require no changes. Any code that parses responses programmatically should be checked against the new types.